**Two cases that call for programmatic tool calling**

Programmatic tool calling lets Claude run tool calls from a script in the code execution container, and it is the better choice than standard tool use on the Claude API in two situations. The first is a task that chains many tool calls, since standard tool use adds latency and tokens with every round trip. The second is a task whose intermediate results are large and ought to be filtered before they reach the context window.